The `client.beta.messages` namespace of the Anthropic Python SDK is the route to cache diagnostics, the Claude API feature that compares consecutive requests to explain a prompt cache miss. The feature's status is stable, and the calls still use this namespace. A normal request passes the `diagnostics` argument to `client.beta.messages.create(...)`, while a streamed request passes it to `client.beta.messages.stream(...)`.

```python
client = anthropic.Anthropic()

reply = client.beta.messages.create(
    model="claude-opus-5-6",
    max_tokens=1024,
    cache_control={"type": "ephemeral"},
    system="You answer questions about a product manual. <document>...</document>",
    messages=[{"role": "user", "content": "How do I reset the device?"}],
    diagnostics={"previous_message_id": None},
)
```